**`~/Library/Messages/chat.db` and the Claude Code iMessage channel**

`~/Library/Messages/chat.db` is the Messages database that macOS protects, and the Claude Code iMessage channel (a research preview plugin that pushes texts into a running session) must be able to read it. When the channel's server first reads the file, macOS displays an access prompt, and you click **Allow**. The prompt carries the name of whichever app launched Bun, the runtime for the pre-built channel plugins. That app could be Terminal, iTerm, or your IDE.